**Instructor notes for a workshop on Claude async tools (Python SDK, Messages API)**

Participants assemble Anthropic's tutorial program, which runs the slow tool `run_tests` in the background on `claude-opus-5-6`, answers the quick tool `list_packages` immediately, and declares a `wait` tool.

*Set expectations before the run.* The program prints Claude's `text` blocks. Typically `claude-opus-5-6` calls `run_tests`, waits, and reports the failed test. It may wait by calling `wait` or by ending its turn, and the loop copes with either. The stand-in sleeps for 10 seconds, so a silent terminal is normal. Neighbors comparing screens will see differently worded reports.

*Two problems to watch for.* A participant who sees `Claude stopped early: max_tokens` raises `max_tokens` in the loop and reruns. One whose program exits with a 400 error looks the message up among the async tool errors.

*Whiteboard exercise.* Scramble the steps of `end_running_calls()`, the cleanup function that this block guarantees:

```python
try:
    run_loop()
finally:
    end_running_calls()
```

The correct order:

1. `unsent = take_finished(0)` gathers finished results without waiting.
2. One failed `tool_result` is appended for each ID in `running`, the calls still in progress.
3. `running.clear()`
4. `packages.clear()`
5. `stop.set()`
6. `executor.shutdown(wait=False, cancel_futures=True)`
7. `add_results(unsent)` stores the results in the history, only when `unsent` holds something.

*Homework.* Both tools are placeholders, and each participant swaps in real ones. Point out that `run_tests` output opens with the package's name. Their own tools should likewise restate what identifies the work, in error output as well as in successful output.